**Domain errors on Create Invite**

`cannot_invite_emails_with_unverified_domains` and `email_domain_not_allowed` are HTTP 400 error codes returned in `error.details.error_code` by `POST /v1/organizations/invites` in the Claude API. The first means that the email address's domain is not one of the verified domains of the organization's parent organization. The second applies when the organization restricts invites to an allowed list of email domains, and that list is either empty or does not include the address's domain.